# Sign Out, Remove or Block: Choosing the Right Action

Administrators of Claude Enterprise organizations can use the Claude Admin API's Sign Out User endpoint, currently in beta, to sign a member out of Claude everywhere. The call is `POST /v1/organizations/users/{user_id}/sign_out`, where the string `user_id` is the User's ID. Whether it is the right tool depends on the goal.

**The member should sign in afresh but keep working.** Use Sign Out User. The person stays in the organization with the same role and can sign back in immediately.

**The member must not come back.** Signing out is not enough, because nothing stops a new sign-in. Remove the member from the organization. If the organization uses single sign-on, blocking the person in the identity provider is the other way to keep them out.

**The concern is an API key or automated work.** Sign Out User does not address it. Three things survive the call:

- API keys
- OAuth tokens that were not issued for the calling organization
- the member's Claude Code cloud sessions and routines

**Only this organization's sessions should end.** Sign Out User is wider than that. It ends sign-in sessions and removes trusted devices wherever the member uses Claude, which includes other organizations they belong to and any individual plan. A contractor who works in two organizations would have to sign in again for both, although just one of them made the request. It is worth telling the member about that reach before sending the call.